`stop_reason == "max_tokens"` with eager input streaming

Checking `stop_reason == "max_tokens"` detects a truncated tool input in the Claude API's Python SDK. The check matters for tools defined with `eager_input_streaming: True`, the setting that streams tool input as it is generated. For a truncated input, the SDK's tolerant parser returns a partial object, so the stop reason on the final message is what reveals the cut.

```python
# stream comes from client.messages.stream(...)
response = stream.get_final_message()
if response.stop_reason == "max_tokens":
    ...  # a tool input may be only a partial object
```